Claude Cookbooks (anthropics/claude-cookbooks) has a fixed rule for dependencies in its CLAUDE.md: packages are added through uv, and pyproject.toml is never edited directly. Two forms of the command are given, a plain one and one with the `--dev` flag, where `<package>` stands for the name of the package being added.

```bash
uv add <package>
uv add --dev <package>
```